**The supervisor under sustained low memory**

The supervisor is the process that runs Claude Code background sessions, the sessions listed in agent view (research preview). When memory on the host stays low, it frees resources on its own by stopping idle sessions. Pinned sessions are spared at first but aren't fully exempt: if stopping the other idle sessions freed nothing, the supervisor stops idle pinned sessions too.